**Memo to the product lead: why prompt caching leads our Claude API agent plan**

You asked why a cost feature ships ahead of the context features for our high-volume billing assistant.

**What we cache.** Tool definitions are the schemas that describe our tools to Claude. Our list is large and doesn't change between requests, and that stability is the condition prompt caching relies on. We write the definitions to the cache once, and the cached prefix can then be reused across thousands of requests.

**What it costs.** Writing to the cache carries a 25 percent markup, so those tokens are billed at 1.25 times base input pricing. The markup pays back on the second request that hits the cache. Caching tool definitions is the suggested first step for a high-volume agent on Claude Platform.

**What follows.** The remaining steps each wait for a signal:

| Step | Approach | Signal |
| --- | --- | --- |
| 1 | Prompt caching on tool definitions | None; enable from the start |
| 2 | Tool search | 10 or more tools, or noticeable baseline context usage |
| 3 | Context editing | Conversations long enough that early results become irrelevant |
| 4 | Programmatic tool calling | Repetitive chains of small calls that could run as one batch |

**Whether later steps make caching redundant.** They don't, because the approaches can be used together. After tool search reduces how many definitions are loaded, caching amortizes the cost of the ones still there. Context editing works on different material altogether: it trims stale tool results as the conversation grows.